# Troubleshooting Claude Code artifacts

These entries concern artifacts, the live claude.ai pages that Claude Code publishes on Pro, Max, Ultra, Team, and Enterprise plans.

**An artifact's file changed without an `Edit` or `Write` call.**
This matches a one-step update, in which Claude makes a small change to the artifact's file as part of publishing. To turn the behavior off, set `CLAUDE_CODE_ARTIFACT_PUBLISH_EDITS` to `0`, for example in `~/.claude/settings.json`:

```json
{
  "env": {
    "CLAUDE_CODE_ARTIFACT_PUBLISH_EDITS": "0"
  }
}
```

**One-step updates continue after the variable was set.**
A session that is already running doesn't reread the variable. Quit Claude Code and launch it again.

**A link that used to work now fails for everyone, including the owner.**
One cause is deletion. Outside a cloud session, pressing `d` on an artifact you own in the `/artifacts` list and confirming deletes it permanently. The link then stops working for all viewers, and the owner is no exception.

**A public page shows `Content is user-generated and unverified.` instead of the author's name.**
Viewers of a public link see that text when they aren't signed-in members of your organization and the artifact isn't on your Claude profile. Add the artifact to your Claude profile and those viewers see your username. Signed-in members of your organization already see your name, in the page header of a public artifact and in the title menu of one shared within the organization.